When Claude Code talks to Bedrock, Mantle or Claude Platform on AWS through a base URL on a non-default port, the port number is part of what it signs. The September 29, 2026 release, Claude Code 2.1.285, made this change for requests to such URLs. The port goes into the Host header that is signed with SigV4.